Enterprise Frontier Safeguards (EFS), Anthropic's beta Zero Data Retention offering for eligible organizations, is not retroactive. It applies from the time the configuration takes effect, so Claude traffic from before setup is not covered. Data written earlier remains where it was originally written until it expires.